**"Where do I change the model?" A configuration question in Claude Managed Agents**

A developer wants to move an agent from `claude-sonnet-4-6` to `claude-sonnet-5-6` and looks through the environment's settings for a model field. The search is in the wrong place. In Claude Managed Agents, a beta feature with the beta header `managed-agents-2026-04-01`, the model, the prompt and the tools all belong to the agent.

An environment answers a narrower question, which is where tools and code run. They run in a sandbox, an isolated workspace such as a container where the agent issues commands and works on files. A cloud environment gives each session a fresh Linux container on Anthropic-managed infrastructure, already stocked with common languages, databases and utilities. A self-hosted sandbox runs on your own infrastructure. The same agent definition serves both.

So the developer makes the change on the agent, after checking that the new ID is supported. Both Sonnet IDs above are, along with `claude-sonnet-5-5` and `claude-sonnet-5`. From the Haiku family, the options are `claude-haiku-5-5` and `claude-haiku-4-5-20251001`.

Had the developer wanted an Opus model, seven are supported: `claude-opus-4-5-20251101`, `claude-opus-4-6`, `claude-opus-4-7`, `claude-opus-4-8`, `claude-opus-5`, `claude-opus-5-5` and `claude-opus-5-6`. Fable contributes `claude-fable-5`, `claude-fable-5-1` and `claude-fable-5-2`. The Mythos entries are `claude-mythos-preview`, `claude-mythos-5`, `claude-mythos-5-1` and `claude-mythos-5-2`.